Admins who want to try automatic model selection in unified Claude before their members do have two choices: "Owners and Admins only," or "Default for specific roles" with Owners, Admins, or both selected. For a pilot with a smaller group of members, the route is a custom role, which has to be created and given members beforehand if the organization lacks one. These options control who gets Auto, the model router that Enterprise plan organizations can enable in beta.